Halfway through defining a release-notes agent for a recipe app, a developer stalls. The agent will read the team's GitHub repository, and he assumes that he must obtain access and paste it somewhere before he can finish choosing tools and writing instructions.

He can keep going. In Claude Managed Agents, Anthropic's hosted agent product, credentials bind at one call, `sessions.create()`, which starts a session (one run of the agent). They are needed at session setup rather than while the agent config is being designed.

That ordering lets him complete the agent config, covering tools, skills, model and system prompt, and then the environment config for the sandbox, with no credential in hand. While designing, he notes that the GitHub connection implies a credential. He gathers it when he sets up the session, where it binds through `sessions.create()` and a smoke test exercises it.